**Moving `served_version_id` forward to the fixed version**

`served_version_id` is set a second time to finish a rollback in Claude Platform's Plugins API. The first change pointed an organization-owned plugin in a `manual` marketplace at an earlier version, which restored it for members and pinned it permanently. A pinned plugin serves a fix only when someone chooses it. Wait until the fixed version's content scan reads `pass` or `warn`, and then set `served_version_id` to the fixed version.